Redesigned Claude projects are designed for long-running or agentic workflows, which Anthropic defines as "work that takes longer than one reply and has more than one part." The threads that carry out a project's work are linked by a shared memory: every thread adds to it and draws from it. According to Anthropic, this reduces the need for complex prompt engineering.